Someone with several repeatable workflows to teach Claude, such as applying brand rules and preparing client reports, faces a choice between one big custom skill and several small ones. Several small skills combine with each other better than a single large skill does, so the better choice is to give each workflow its own skill directory and its own skill.md. Anthropic's name for this best practice is "Keep it focused."